Every evening, gardeners photograph sick tomato plants and ask a plant-care app what went wrong, while the app's developer runs prompt experiments under the same Claude API organization. She wants Anthropic to see these as different sources of traffic, and she assumes she would first have to hand over a subscriber list.

User profiles do the job with no such list. On the Claude API, a user profile stands for one end customer, meaning a customer who uses Claude through her product. It lets Anthropic tell that gardener's traffic apart from her own experiments and from every other gardener's requests. She creates a profile per gardener, receives an opaque ID from Anthropic, and sends that ID with each request made for that person. Neither creating nor using profiles requires sharing identifying information about the gardeners.